**We launched yesterday, traffic jumped, and Claude on Microsoft Foundry started throwing `429 Too Many Requests`. Is something broken, and who do I ask for more capacity?**

A 429 means you have exceeded your rate limit. In your application, add retry logic with exponential backoff, which means waiting progressively longer between attempts. If your traffic needs more headroom, consider requesting a rate limit increase, which for Claude in Microsoft Foundry goes through the Azure portal or Azure support. Keep in mind when writing the retry code that Foundry responses omit Anthropic's standard rate limit headers, such as `anthropic-ratelimit-tokens-reset`, so manage rate limiting through Azure's monitoring tools.